**Q: We're shipping a device containing compiled GPLv3 software. Can we simply put the source code in the box?**

That is option 6(a) of GPLv3: convey the object code in, or embodied in, a physical product, accompanied by the Corresponding Source fixed on a durable physical medium customarily used for software interchange. Object code means any non-source form of a work, and Corresponding Source is the source code needed to generate, install, run and modify it.

Section 6 permits conveying a covered work as object code under the terms of sections 4 and 5 only if you also convey the machine-readable Corresponding Source under the license in one of its listed ways, of which 6(a) is the first. THIRD_PARTY_NOTICES.md in anthropics/skills reproduces GPLv3 as the license for FFmpeg 7.0.2.